**If Anthropic encrypts with my key, haven't I just handed it over?**

*I always assumed "customer-managed key" meant uploading a key to the vendor and losing sight of it. Is that how it goes with Claude?*

No. With customer-managed encryption keys (CMEK), the key is one you hold in your own AWS KMS, Google Cloud KMS, or Azure Key Vault, and control of it remains with you while Anthropic uses it to encrypt certain Claude data at rest. That control gives you three abilities. You can rotate the key, you can audit how it is being used, and you can take away Anthropic's access to it.